# Worked Example: A Workspace's First Days with the Claude Slack App

Marcus is setting up Claude Tag for his company and asks Priya, the Slack admin, to approve the Claude app. Priya has no Claude account and doesn't need one, since Marcus handles the rest of the setup in the Claude console.

After installing, Priya needs the code that pairs the workspace with Marcus's Claude organization. She could post `@Claude connect` with no other text in a channel belonging only to their workspace, avoiding guest and shared channels, where Claude can decline to reply. She chooses the other route and sends a single word in a direct message with Claude:

```
connect
```

Claude returns a code. Priya forwards it to Marcus immediately, because it expires after 15 minutes.

The next day a designer, Lena, opens a direct message with Claude. She hasn't linked a Claude account, yet the welcome message arrives as it does for any workspace member, and it suggests public channels to add Claude to. Lena assumes her account is already connected because the app holds the `users:read.email` scope. It isn't. That scope lets Claude read her profile email for checks such as the email domain when she connects, but she still has to run the Connect step in Slack herself.

From then on, about once a week, the person who connected the workspace receives a direct message from Claude proposing more public channels. Claude drew the proposals from public channel names, topics and purposes and from public-channel search, without joining any of the channels to assess them. If the suggestions aren't wanted, the recipient can stop them from any one of those messages.